`VectorDB.search(query, k=20)` is the Python retrieval method in the Claude Cookbook's Contextual Retrieval guide (September 2024). It embeds the query with Voyage AI's `voyage-2` model, scores every stored chunk with a dot product, and keeps the `k` highest-scoring chunks. Each result is a dictionary holding `metadata` and `similarity`. If no data is loaded, the method raises a `ValueError`.

```python
if not self.embeddings:
    raise ValueError("No data loaded in the vector database.")
similarities = np.dot(self.embeddings, query_embedding)
top_indices = np.argsort(similarities)[::-1][:k]
```